"Validate inputs" is a standing rule for applications that run tools for the Claude API: check the arguments that Claude produced for a tool call, and do so before executing the tool. The rule says always, so it covers every call. With a `get_weather` tool whose schema requires `location` and limits `unit` to `celsius` or `fahrenheit`, the application confirms that the location is present and that any unit is one of those two values. Only then does it run the lookup.